Owen is reviewing startup logs for an internal agent. The very first status report already lists his tool server as connected, and he suspects it is wrong, since he assumed nothing could have connected before the run's opening message.

The report is accurate. In the Claude Agent SDK, a query starts with a `system` message of subtype `init` that lists the status of each Model Context Protocol (MCP) server, the source of the agent's external tools. For servers passed in `options.mcpServers`, Claude Code emits that message after the first-turn connection wait, a period in which it waits for servers to connect before the first turn. A server passed this way that connected within the wait therefore shows `"connected"`.

A server whose connection deadline expired reports `"pending"` or `"failed"` instead, depending on timing.